The owner of a bicycle shop in Hanoi sells bikes, rents some out, offers repairs and needs to advertise for a mechanic. One of his postings was refused, two bikes sold yesterday, and he can't tell which postings draw interest.

The sell-on-eno skill in the Eno.vn plugin for Claude Code lists and manages a shop's items, rentals, services or jobs on eno.vn, a marketplace in Vietnam. Those four categories cover his bikes, hires, repairs and vacancy. The skill creates listings that go live, so he should have the details right before asking for one. It fixes refusals, which addresses the rejected posting, and it marks items sold. For a larger range, it imports or syncs a catalogue. It also reads views and leads, which shows him the attention his listings receive.